A drug discovery scientist at a small biotech finally has a data-processing routine that works, and she dreads explaining it again from scratch every Monday. Her team also needs well-sourced background on the diseases their programs target.

In Claude Science, Anthropic's research product in Claude, any pipeline can be saved as a reusable skill, so the working routine is kept for later use. Her lab's preferred tool can be linked with a connector. Either way, every future session inherits the skill or connector automatically. For the background work, Claude Science includes fully sourced indication dossiers (an indication is the condition a treatment addresses), which Anthropic says are available today, and a growing set of skills that build the case behind every program.